`/marketplace/users/{userId}/apps` is a Zoom Marketplace API path that, called with GET, gets a user's app requests. Extending it with an app ID and `subscription` gives a PATCH endpoint that enables or disables a user's app subscription. The Zoom plugin's reference in Anthropic's knowledge-work-plugins repository lists both under the App tag with the operation IDs shown here.

```
GET   /marketplace/users/{userId}/apps                        getUserAppRequests
PATCH /marketplace/users/{userId}/apps/{appId}/subscription   Enable/Disableuserappsubscription
```